**Q: A skill is a skill, right? I assumed one that comes from my claude.ai account is treated exactly like the `SKILL.md` files I keep in `~/.claude/skills/`.**

They aren't treated identically. A synced skill, meaning one enabled for your claude.ai account, is downloaded by Claude Code from that account. It isn't a file that you wrote on the machine where the session runs. Because of that origin, Claude Code applies rules to synced skills that don't apply to skills stored in the local skills locations. One example is that Claude Code v2.1.228 or later sanitizes the display text a synced skill supplies, such as its description, by removing control characters. Another is that a local skill wins when the two share a name and you type `/<name>` in your terminal.